An internal developer portal has a text box where engineers type instructions such as "Summarize the repo README". Its Go backend already holds a Claude Managed Agents session and needs to pass the typed text to the agent.

Input to a session is sent as events, using `client.Beta.Sessions.Events.Send` in the Go SDK's beta namespace. A user message is one kind of event, and the Go types nest it in two unions, which are structs where one `Of...` field selects the variant. `OfUserMessage` picks the event type, and `OfText` picks the content block type:

```go
_, err = client.Beta.Sessions.Events.Send(ctx, session.ID, anthropic.BetaSessionEventSendParams{
    Events: []anthropic.BetaManagedAgentsEventParamsUnion{{
        OfUserMessage: &anthropic.BetaManagedAgentsUserMessageEventParams{
            Content: []anthropic.BetaManagedAgentsUserMessageEventParamsContentUnion{{
                OfText: &anthropic.BetaManagedAgentsTextBlockParam{
                    Text: "Summarize the repo README",
                },
            }},
        },
    }},
})
if err != nil {
    panic(err)
}
```

Both `Events` and `Content` are slices. To see the reply live, the backend opens the session's event stream before this call, since the stream delivers only later events.